A lead engineer at a logistics firm is moving a routing service to a new language. She has committed a first draft of the team's translation rules and wonders what comes next, since some decisions clearly won't fit any general rule. In Anthropic's Claude Code Migration Kit, the next prompt is `prompts/02-gap-inventory.md`. It belongs to Step 1 of a migration, and its prerequisite is a draft RULEBOOK.md that has already been committed. The order matters because the gap inventory records what the rulebook's defaults won't cover, so those defaults have to exist before the leftovers can be identified. She does not need to design the table's layout herself: the kit's `templates/inventory.tsv` defines the columns. With her draft rulebook committed, she can run the gap inventory prompt in Claude Code.